Priya leads the platform team at a logistics company. Her engineers juggle pages, outages, customer complaints and weekly shift changes in Slack, and she wants help with all of it without configuring an assistant from scratch every time something breaks.

The claude-tag-oncall plugin, in Anthropic's claude-tag-plugins GitHub repository, gives oncall skills to Claude Tag, which is @Claude in Slack. A team sets it up once. From then on, new incident channels start with the team's context, alert feeds are sorted into signal and noise, and alerts and incidents are investigated and fixed where possible. Reported customer problems are run to closure, and the rotation handoff runs by itself.

To begin, Priya asks "@Claude set up oncall" in her team's public monitoring channel, the standing channel where its alerts land.